**Claude citations: compatible API features**

Citations, the Claude API feature that returns the exact document passages supporting each claim, works with other API features. These include prompt caching, token counting and batch processing. Enabling citations on a document therefore does not rule out any of the three. With prompt caching, for instance, a `document` block can have citations enabled and also carry `cache_control`. Structured outputs is an exception: combining it with citations returns a 400 error.